An IT administrator at a logistics firm wants her backend to create meetings, manage users and pull reports across the company's whole Zoom account, and she also wants Zoom to tell her backend when something happens. She isn't sure the two can work together.

The partner-built Zoom plugin in Anthropic's knowledge-work-plugins GitHub repository has a use-case guide for this, titled "Server-to-Server OAuth With Webhooks," which it labels a common enterprise pattern. The guide says the pattern shows up constantly in high-frequency forum clusters, through three questions:

- "Can I use Server-to-Server OAuth with webhooks?"
- "How do I validate webhook requests?"
- "How do I automate meeting/user/report operations across the account?"

The file is `partner-built/zoom-plugin/skills/general/use-cases/server-to-server-oauth-with-webhooks.md`. It covers the skills needed, a four-step architecture, key clarifications about authentication, and hard requirements for the webhook endpoint.